**Q: Who gets background summarizing in Claude Code? I use the desktop app over SSH on a Team plan.**

Your plan and session type both qualify. The feature is precompute compaction, in which Claude Code summarizes a conversation in the background before the context fills, shortening the wait at automatic compaction. These conditions decide where it can run:

* **Plan**: Pro, Max, Ultra, or Team.
* **Session**: an interactive terminal session, a background session, or a local, SSH, or WSL session in the desktop app.
* **Feature flags**: feature-flag fetching is required, meaning Claude Code must be able to fetch feature flags from Anthropic.

Where it's available, it is on unless you set `precomputeCompactionEnabled` to `false`. Keep in mind that each summary written in the background counts toward your usage.